A 401 during validation of an MCP OAuth credential in a Managed Agents vault is the condition on which a refresh-token exchange is attempted. If the token endpoint answers with an error, the attempt's `status` is `failed` and the captured error response appears in its `http_response`, which stays unpopulated for every other outcome. The Claude API's beta `mcp_oauth_validate` endpoint reports all of this in the `refresh` field, set to null if no refresh was attempted.